A student in a law school clinic may need to tell a client where a case stands, bring the supervising professor up to date, or prepare a status report for a court. For the first task the student types `/legal-clinic:status client`, for the second `/legal-clinic:status internal`, and for the third `/legal-clinic:status court`. All three commands invoke the same `status` skill, part of the legal-clinic plugin that Anthropic publishes on GitHub in anthropics/claude-for-legal.